Every call from a shift-scheduling tool for restaurants fails with a 400 error right after the model name changes to Claude Haiku 5.5. The request still reserves a set number of tokens for the model to reason with, as it did on Claude Haiku 4.5.

That setting is the cause. Claude Haiku 5.5 rejects `thinking: {"type": "enabled", "budget_tokens": N}` in Messages API requests. It uses adaptive thinking, set without a budget:

```json
{
  "model": "claude-haiku-5-5",
  "max_tokens": 16000,
  "thinking": { "type": "adaptive" },
  "messages": [{ "role": "user", "content": "..." }]
}
```

Response parsing deserves a check in the same pass. A response holds a list of content blocks, and code that treats the first block as the finished schedule should pick blocks by their `type` instead of by position.